**Q: We disabled `mail.delete` in the Claude for Outlook manifest, so Claude can't delete our mail anywhere now, correct?**

That's broader than what the setting does. It covers only the add-in installed from that manifest. Claude on the web, Claude Desktop, and any Claude for M365 add-in deployed without the setting can still delete mail through the Microsoft 365 connector.

To close that path, go to your Claude organization's connector settings and block these three Microsoft 365 connector tools:

* `outlook_trash_thread`
* `outlook_batch_delete_messages`
* `outlook_delete_draft`

The manifest setting also leaves the mail-deleting tools of other connectors working.